Six actions make up board management on the no-cows board when it is used from Claude: claiming, moving, commenting, labeling, proposing and opening a PR, meaning a pull request. The marketplace listing on claude.com that gives this set, worded as "claim, move, comment, label, propose, open a PR", belongs to the No Cows plugin.